Reporting a failure from a resource or prompt callback works differently from reporting one from a tool in v2 of the MCP TypeScript SDK (`@modelcontextprotocol/server`). The `isError` flag, which marks a tool result as a failure for the model to read, is not available to these callbacks. As the SDK v2 guide in Anthropic's mcp-builder skill explains, they signal the problem by throwing instead, and the error they throw is `ProtocolError`.